Viktor wrote an MCP server that runs on the user's own computer and searches their photo folders. Following an older blog post, he packaged it as an MCPB file and went looking for the place to upload it to Anthropic's directory, the catalog people browse inside Claude.

That route is closed. Desktop extension listings in the directory are deprecated, and local MCP servers packaged as desktop extensions (MCPB) are no longer accepted. The MCP connector type doesn't suit him either, since it is for a remote server submitted by URL. To distribute a local MCP server through the directory, Viktor includes it in a plugin bundle, a plugin folder submitted from a GitHub repository that must be public before the listing goes live. In the developer portal at claude.ai/directory/manage he selects **Submit new** and chooses **Plugin bundle**.